After giving a Claude Tag channel rule an environment, you can verify which environment a particular Slack channel ends up with. Open that channel's page, switch to the **Advanced** tab, and look under **Sessions** for **Environment**. If a name-pattern rule supplies the value, you see the environment's name and the pattern after the word "Currently". Don't take that text as proof for Slack Connect channels or for channels where Claude has channel-only access, because sessions there skip the rule even when the "Currently" line names it.